**Poll for Work on Google Cloud (Anthropic managed)**

On Google Cloud (Anthropic managed), the beta Poll for Work endpoint, which long polls a self-hosted sandbox environment's work queue, is reached at `claude.googleapis.com`. The project and workspace are part of the URL, and a gcloud access token is sent as the bearer credential:

```bash
curl https://claude.googleapis.com/v1/projects/$ANTHROPIC_GOOGLE_CLOUD_PROJECT/locations/global/workspaces/$ANTHROPIC_GOOGLE_CLOUD_WORKSPACE_ID/invoke/v1/environments/$ENVIRONMENT_ID/work/poll \
    -H 'anthropic-version: 2026-10-21' \
    -H 'anthropic-beta: managed-agents-2026-04-01' \
    -H "Authorization: Bearer $(gcloud auth application-default print-access-token)"
```

Developers do not need to make this call directly; the pre-built environment worker in the SDKs and CLI makes it automatically.